Viktor is debugging a code-migration agent built on the Claude Agent SDK and wants to read exactly what was sent to the model and what came back. He was about to build a logging proxy for it.

`OTEL_LOG_RAW_API_BODIES` makes that unnecessary. It exports the full Anthropic Messages API request and response JSON as OpenTelemetry log events named `claude_code.api_request_body` and `claude_code.api_response_body`. Two modes exist:

* `1` places the bodies inline in the events, truncated at 60 KB by default.
* `file:<dir>` writes untruncated bodies to disk and puts a `body_ref` path in the event.

Viktor's requests are long, so he chooses `file:` followed by a directory path and follows each `body_ref` to the complete JSON. Bodies can include the entire conversation history, so the variable should stay unset unless the observability pipeline is approved to store the data the agent handles.